**Q: Is there a way to have a Claude Code hook installed but dormant until I switch it on?**

Yes. The hook-development skill of the plugin-dev toolkit, in Anthropic's claude-plugins-official GitHub repository, describes this as Pattern 9, "Temporarily Active Hooks." These are Claude Code hooks that only run when explicitly enabled by a flag file, meaning a file whose presence acts as the switch. The hook script first checks whether that file exists, and if it doesn't, the script leaves immediately with `exit 0`:

```bash
FLAG_FILE="$CLAUDE_PROJECT_DIR/.enable-security-scan"

if [ ! -f "$FLAG_FILE" ]; then
  # Quick exit when disabled
  exit 0
fi
```

Any real work goes below that check. The same reference notes that Claude Code must be restarted after creating or removing the flag file for hooks to recognize the change.